Branch B of the smb-onboard example in Anthropic's Small Business plugin starts from a customer follow-up headache. Claude responds by naming functions rather than platforms: "a CRM and your inbox". The made-up owner uses Pipedrive, which has no Cowork connector, and picks a CSV export over a Zapier connection. Claude accepts the choice, says the owner can say "connect Pipedrive" later, and moves on to email so it can surface customer threads waiting on a reply and draft replies.